A skipped-action result in Claude API computer use (`computer_toolset_20260801`) answers a `tool_use` block that was not run because an earlier action in the same response failed. It is an error result with fixed wording in `content`:

```json
{
  "type": "tool_result",
  "tool_use_id": "toolu_01Xf5W1sD8Q9aBcJ7kLmN2pQ",
  "toolset_name": "computer",
  "is_error": true,
  "content": "Not executed: an earlier computer action in this turn failed."
}
```

The wording, called halt text, must be reproduced exactly. The browser use tool has its own halt text.